Amara handles internal tooling support. A teammate reports that a plugin "acts like the old one," and she needs to learn which release is really on his machine and where its files live.

Claude Code keeps both answers under `~/.claude/plugins/`. The file `installed_plugins.json` holds a record for every plugin install, with three fields: `scope`, `installPath`, and `version`. The plugin files themselves sit in the `cache/` directory.

Amara asks her teammate to open `installed_plugins.json`, find the plugin, and read out its `version` and `installPath`. She can then look at the actual files in `cache/`.

These records describe what Claude Code has fetched to disk. That is separate from what his running session has loaded, since a session uses the plugin set from startup or from the last reload.